building-mcp-servers is a skill in the Celigo plugin, available in the Claude marketplace, for building Celigo MCP (Model Context Protocol) server resources. These resources are endpoints that expose Celigo Tools and builder-mode APIs to external AI agents and MCP clients. The plugin's listing says to use the skill for tasks that include creating MCP servers and linking tools or APIs.